`stream=True`, `messages.stream()` and an explicitly overridden `timeout` each suppress a guard in the Claude API Python SDK. That guard raises `ValueError` on non-streaming requests with a large `max_tokens` that the SDK estimates will exceed about 10 minutes. Any one of the three is enough. This example takes the first route, which returns a raw event iterator.

```python
for event in client.messages.create(
    model="claude-opus-5-6",
    max_tokens=64000,
    messages=[{"role": "user", "content": "Write a story"}],
    stream=True,
):
    print(event.type)
```